**Routing workflows: output quality and specialized tools**

A routing workflow, which categorizes a request and sends it to a dedicated pipeline, brings two benefits related to specialization in applications built with Claude. The first is better output quality, because every category gets prompts designed for that specific use case. The second is specialized tooling: different categories can use different APIs, databases or processing steps, so the pipelines do not have to share a single toolset.